The spelling `customId` looks like ordinary camelCase, but in a message batch request built with the Claude PHP SDK it is a trap. The SDK sends that key exactly as it was typed, and the request therefore has no `custom_id`, the field that identifies a request within a batch. Use `customID` or `custom_id` for the key.

```php
// Wrong: goes out as written, so the request has no custom_id
['customId' => 'ticket-7', 'params' => [...]]

// Right
['customID' => 'ticket-7', 'params' => [...]]
['custom_id' => 'ticket-7', 'params' => [...]]
```